# Pennylane and its connector for Claude

Pennylane is an accounting and financial management platform used by SMEs (small and medium-sized enterprises) and by the accounting firms that serve them. A Pennylane connector is listed in the claude.com marketplace. With it, a user can ask Claude about their Pennylane data, including invoices, bank transactions, the ledger, financial statements and VAT.

Two limits define what Claude can reach through the connector. Access is read-only, and it covers only the data that the signed-in user can already see in Pennylane. A record hidden from that user in Pennylane is therefore also out of Claude's reach.

Within those limits, the connector covers a wide part of a company's books. It includes the company context and fiscal years, along with customers and suppliers. Commercial activity is covered through customer and supplier invoices and payments, and through bank transactions. The bookkeeping layer consists of the chart of accounts, journals and ledger entries. For reporting, Claude can read the trial balance, the income statement and the balance sheet, as well as VAT and corporate tax returns. A change log spanning 4 weeks completes the set.

The origin of the numbers is also specified. According to the connector's listing, figures "come straight from Pennylane's ledger, computed server-side, so Claude doesn't recalculate amounts itself." Server-side means that the calculation is done on the server and Claude receives the result. By that account, an amount that Claude reports from a balance sheet or trial balance has already been computed before it reaches the conversation.